**Choosing the right hook event**

*My script is fine and it's in my settings, but it doesn't run at the moment I expect in Claude Code. Could I have attached it to the wrong thing?*

Yes, the wrong event type is one reason a Claude Code hook doesn't fire when expected. Three events are worth comparing:

- `PreToolUse` fires before a tool executes.
- `PostToolUse` fires after the tool has executed, so it can't undo the action.
- `PermissionRequest` fires when Claude Code is about to ask you for permission.

Decide which moment you need, then verify that you're triggering that event. Running `/hooks` lets you confirm which event your hook is listed under.